**String or object: what type is a tool's `input` when I stream from the Claude API?**

*I'm defining types for my client and can't decide. The events look like strings, but I expected structured arguments.*

Both forms exist, at different stages. While a `tool_use` content block (Claude's request to call one of your tools) is streaming, it receives deltas of type `input_json_delta`. These update the block's `input` field through `partial_json`, which is a string holding a fragment of JSON:

```sse
event: content_block_delta
data: {"type": "content_block_delta","index": 1,"delta": {"type": "input_json_delta","partial_json": "{\"location\": \"San Fra"}}
```

That fragment stops inside a value and isn't a complete JSON document. The API sends partial strings to support maximum granularity. The final `tool_use.input`, however, is always an object. Type `partial_json` as a string and the finished `input` as an object.